**If Claude cleans up my invoices, won't I just get a plain grid that I still have to set up myself?**

No, the result goes beyond a plain grid. When Claude organizes invoice data into a spreadsheet, it also builds in features that make the file practical to work with. Each column gets a clickable filter for narrowing down the rows, the headers are frozen so they stay in view, trend charts show how the numbers move, and formatting makes the sheet easier to read. Keep in mind that these appear once you download and open the file. The preview in Claude's chat shows only the basic structure of the data, so don't judge the setup from there.